**Folder instructions in Claude Cowork only change when I edit them myself, yes? Also, where are they?**

Not quite. Claude can update folder instructions on its own during a session as it learns more about how you work, so they may change without an edit from you. You'll find them in the Customize panel in Claude desktop. Their job is to add project-specific context whenever you select a local folder. That makes them narrower than global instructions, the standing instructions that apply to every Claude Cowork session.